Months after installing a handful of community skills, Grace, who supervises a law school clinic, wants the newer versions. Her concern is that an author might have changed what a skill does since she first read it.

The Legal Builder Hub plugin in Anthropic's `claude-for-legal` repository applies the same security posture to updates as to installs. Grace checks for updates to her installed skills with:

```
/legal-builder-hub:auto-updater
```

The auto-updater pins to commit SHAs, the identifiers of specific commits, rather than to tags, which are mutable. For each update it shows the full diff, including changes to hooks and MCP. It then requires her explicit approval per update, so accepting one skill's new version does not accept another's. The security section of the plugin's README states: "There is no auto-apply mode."